`--org` and `--state` must each be distinct per child when `axt-verify` is used with a parent-organization Compliance Access Key. Run a separate copy for every child organization's Access Transparency transparency log (beta). To get a child's UUID, switch to that organization in the account menu at the bottom of the Claude Console sidebar and open `platform.claude.com/settings/organization`. The parent's list of organizations in the Console shows it too. Compliance API responses are not the place to take it from.